**How does Claude's advisor know what it's being asked if the call has no arguments?**

*Every tool I've built takes a query or some parameters. I can't find one here.*

The advisor tool (beta) has no question to pass. When the executor, meaning the model working on your task, calls the advisor, its `server_tool_use` block has `name: "advisor"` and an empty `input`. That is the normal form of the call.

The work is divided this way: the executor signals timing, and the server supplies context. The executor determines when to call, as it would with any other tool in your `tools` array. Anthropic then gives the advisor model the executor's transcript as quoted context, and the advisor bases its plan or course correction on what it reads there.